**The `output_cls` argument**

`output_cls` is the argument of LlamaIndex's `MultiModalLLMCompletionProgram.from_defaults` that receives the Pydantic class into which the answer is parsed. The Claude Cookbook LlamaIndex multi-modal notebook (Python, March 8, 2024), which reads stock information from an image with `AnthropicMultiModal`, passes `output_cls=TickerList`. That model has a `fund` string and a `tickers` field holding a nested list of `TickerInfo` objects.

```python
from pydantic import BaseModel

class TickerInfo(BaseModel):
    """List of ticker info."""
    direction: str
    ticker: str
    company: str
    shares_traded: int
    percent_of_total_etf: float

class TickerList(BaseModel):
    """List of stock tickers."""
    fund: str
    tickers: list[TickerInfo]
```